**Q: I put a `try` around `get_final_message()` to catch broken tool JSON from Claude, then planned to reply with an error `tool_result`. The exception still escapes. Why?**

Your guard is in the wrong place. With eager input streaming (`"eager_input_streaming": True` on a tool), JSON that the Anthropic Python SDK cannot parse at all raises `ValueError` from the stream iterator. Wrap the stream itself:

```python
while True:
    try:
        with client.messages.stream(
            model="claude-opus-5-6", max_tokens=64000,
            tools=tools, messages=messages,
        ) as stream:
            for event in stream:
                pass
            response = stream.get_final_message()
    except ValueError:
        continue  # re-issue the turn; add a retry cap
    break  # or go on to handle response
```

The error reply won't work either. The exception fires before the `tool_use` block completes, which leaves no `tool_use_id` to answer. Send the same turn again, with a bounded number of retries.